Arjun operates Claude Code's self-hosted runner for a robotics startup. A developer tells him that her changes disappeared after a resumed session made a commit, and he wants to know how that could happen.

The Claude Code 2.1.345 changelog warns about this case. In resumed sessions on a kept disk with `--push-outcome-on-release`, old copies of files can undo a teammate's work on commit. The remedy is to use a new disk for each session, so Arjun stops reusing disks.

He has a second thing to check, because he put his own `git` script in git's place. The same release made a breaking change to what Claude Code passes to git. If such a script blocks what it doesn't know, sessions and plugin installs can fail, so Arjun reviews what his script rejects.